**Hourly project breakdown with a parent org key: possible? I assumed the usual 3-day hourly limit applied.**

It doesn't apply to that key. In Claude Platform's Usage and Cost Analytics API, where reports by project are in beta (header `analytics-usage-cost-2026-08-24`), a parent organization's key, which reports across child organizations, can group by `claude_project_id` under only one set of limits:

- `group_by[]` contains no other dimension, such as `model`. Here `cost_type` and `token_type` don't count as other dimensions.
- `time_bucket_width` is `1d` or is not set.
- The range is at most 31 days.

That rules out `1h` and `1m` buckets, and it rules out combining projects with `model`. A request that breaks a grouping limit returns a `400` error. Every organization that the request reads also needs access to project tags.